**Q: Why would my agent's notification script fire twice in one turn? It only asked to run it once. We're on self-hosted Claude Managed Agents with Docker Compose.**

One possible cause is the sandbox time limit. On Docker Compose and Kubernetes, a sandbox stops after about 1 hour, even in the middle of a tool call, and the turn continues in a new sandbox. The interrupted call is then run again from the start, so any side effects from the first, partial run can happen a second time.

There is one exception. If your client approved that tool call, it isn't repeated and returns an error instead.

Since a call can execute twice, avoid giving the agent commands that cause harm when repeated, particularly in turns long enough to reach the limit.